Traffic on port 7844, over TCP/UDP and outbound to the tunnel edge, must not be blocked if an MCP tunnel on Claude Platform (research preview) is to connect. A firewall that blocks it is a common cause of a tunnel that won't come up. Whenever the connection fails, look at the logs of cloudflared, the component that connects out to the edge, before anything else.